**Q: There's a cost endpoint and an "effective limits" endpoint for Claude Enterprise. Which goes first, and why both?**

They answer different questions. The cost endpoint of the Usage and Cost Analytics API reports what the organization spent across a date range and can group that spend by member, so it tells you who is spending what. `GET /v1/organizations/spend_limits/effective`, part of the Spend Limits API, tells you which cap applies to a given member. In a combined workflow, call the cost endpoint first to choose the members worth examining, then read the effective limit for each of them. The Enterprise Admin API key needs `read:analytics` for the first call and `read:spend_limits` for the second. The Spend Limits API does not serve Claude Console organizations.